A trivia-night question generator is going on hold for two months while its team builds another product. The developer's idea is to switch off the company's encryption key so that everything stored freezes, expiry clock included, until work resumes.

Claude Platform doesn't behave that way. The generator's workspace has a customer-managed key (CMEK), an encryption key that the customer keeps in its own key management service. Revoking or disabling it means that, once the key stops working, Anthropic can't decrypt the protected data until the key is re-enabled or Anthropic's access is restored. Retention periods, the spans for which data is kept, keep running the whole time. Disabling the key doesn't itself delete data, and it doesn't pause those periods either.

The developer should count the two months against retention. Enterprise Frontier Safeguards (beta) or Enterprise Data Controls provides access to CMEK.